A developer at a small bakery chain maintains the online ordering site. Orders have started failing, and she has spent the morning changing things at random without learning why. She wants a method that moves in order from the symptom to a repair.

The debug skill in the Engineering plugin gives her that order. The plugin is part of Anthropic's `anthropics/knowledge-work-plugins` repository on GitHub. It is designed primarily for Cowork, Anthropic's agentic desktop application, and also works in Claude Code. Invoked as `/debug`, the skill runs a structured debugging session to find and fix issues systematically.

The session has four steps:

1. Reproduce the problem.
2. Isolate where it occurs.
3. Diagnose the root cause.
4. Fix it.

Because the fix comes last, the session first establishes what is failing and why, which is what her random changes had skipped.